**When a user's own plugin doesn't load**

If a plugin that someone uploaded personally, or installed from a marketplace outside their organization, is absent from a conversation in Claude Desktop on third-party platforms (3P), check what kind of chat it is. One kind admits only the organization's plugins and those from its marketplaces, whose hooks still see prompts and tool results just as they would elsewhere. That kind is the incognito chat, which is kept out of history and search and is available from version 20.10192.0 with `incognitoChatsEnabled` set to `true`.